**Q: We haven't configured any plugin restrictions for Claude Code. Where could a mod on a developer's laptop come from?**

That depends on the plugin controls your organization has, since a mod is a plugin that runs code inside Claude Code. With no controls, a user can load one from any marketplace, from any directory passed with `--plugin-dir`, or from code Claude writes during a session. Two further routes exist whether you have no controls, a marketplace allowlist, or an allowlist plus `disableSideloadFlags`: a mod in a plugin synced from claude.ai, and a mod in a skills-directory plugin. The skills-directory route closes when your marketplace allowlist leaves out `skills-dir`.